**Covering open-ended questions at the cost of extra requests**

A travel company's trip chat may be asked, "My flight was canceled. Can I get a refund, and does my hotel booking change too?" Questions this broad can call for several searches, and Claude can request them one after another. Each time, the app must send the Claude API a further request with what the search found. A single search therefore means two requests where searching before the call would take one, and the answer arrives later. Features that handle any topic accept that delay and let Claude search with a tool.